**Fewer tabs during integration work**

A freelance developer named Tomás is adding Airwallex to a client's booking site. He keeps one browser tab open for guides, another for endpoint details and a third for testing, and he copies text from each into his conversation with Claude. He wants that material to be available where he is already working.

The Airwallex Developer connector in the Claude marketplace addresses this. It is a Model Context Protocol (MCP) server that brings three things directly to Claude: Airwallex documentation, API references and sandbox testing tools. The stated purpose is to help developers integrate with Airwallex capabilities.

Those three items match Tomás's three tabs. He adds the connector with the "Add to Claude" link on its marketplace listing and begins with his Airwallex sandbox credentials.